`unrestricted` networking exposes a Claude Managed Agents (beta) cloud sandbox to two problems, one outbound and one inbound. Outbound, anything in the sandbox can leave it, including files, tool outputs, and any credentials or secrets the developer placed there. Inbound, the webpages, API responses and other content that the agent reads can contain instructions that change what it does next, which is called prompt injection. `limited` networking with an explicit list of hosts reduces these risks.